**`editChatbotMessage` and `deleteAChatbotMessage`**

`editChatbotMessage` and `deleteAChatbotMessage` are the operation IDs of two Zoom Chatbot API operations that act on an existing chatbot message. The first edits the message with PUT, and the second removes it with DELETE. As listed in `chatbot.md`, a rest-api reference of the partner-built Zoom plugin for Claude in Anthropic's `knowledge-work-plugins` repository, they share a single path template with a `{message_id}` placeholder:

```
PUT    /im/chat/messages/{message_id}
DELETE /im/chat/messages/{message_id}
```